An application that read invocation metrics from a Bedrock stream stops receiving them once it moves from 0.x to 1.x of the `anthropic` Python SDK, and opening an issue is what the SDK requests from its developers. An application that only discarded those events can remove its filter. Both outcomes trace to the `amazon-bedrock-invocationMetrics` frame, which 1.x skips as an unknown event type when streaming from Bedrock.